Lena's team publishes a charting library on npm along with a Claude Code plugin for it. She wants the plugin offered only in projects that declare the library as a dependency, and a folder name tells her nothing about that.

The `manifestDeps` signal under `relevance.signals` in `marketplace.json` looks at dependencies in package manifests Claude has read during the session. Every entry holds two JavaScript `RegExp` source strings. `file` is tested against the manifest's path without regard to case. `pattern` is tested against that file's contents, and there case matters.

```json
"manifestDeps": [
  {
    "file": "[/\\\\]package\\.json$",
    "pattern": "\"acme-charts\"\\s*:"
  }
]
```

Lena's first draft spelled the name `Acme-Charts` in `pattern`, which would miss the lowercase dependency. Both values are regular expressions, not globs, and Claude Code skips manifests larger than 512 KB.